**Do all my scheduled tasks in Claude Code Desktop share one permission setting? And are the allow rules I already wrote ignored for them?**

No on both points. Each scheduled task has its own permission mode, which you set when you create the task or later when you edit it. Two tasks can therefore use different modes. Allow rules in `~/.claude/settings.json` also apply to the sessions that scheduled tasks start.

A run can still stall on a permission prompt. When that happens, answer it in that run's session: open the task's detail page and click the run's row in the **History** list.